In Claude Managed Agents (beta, header `managed-agents-2026-04-01`), a scheduled deployment starts agent sessions on a recurring schedule, and two fields of its `schedule` object control the timing. `schedule.expression` holds a standard POSIX cron expression with five fields in this order: `minute hour day-of-month month day-of-week`. `schedule.timezone` holds an IANA timezone identifier, for example `"America/Los_Angeles"`. The Claude Console can generate cron expressions and validate them.

```json
{
  "type": "cron",
  "expression": "0 20 * * 5",
  "timezone": "America/New_York"
}
```